Ravi finished a quarterly review deck in Claude and told his manager it was ready. She replied that she couldn't open it. His workaround was going to be screenshots in an email, with feedback typed back by slide number.

Claude Slides fits better, because it lets a team share and edit a deck directly in Claude. The reason his manager was locked out is simple: a new deck can't be opened by anyone else until its owner shares it. Ravi clicks Share, adds his manager and his sales engineer, and gives them edit access. From then on, both can work on the same deck, changing slides themselves or leaving comments that ask Claude for a change.